**Q: What files and folders does a new agent need in the anthropics/financial-services repo?**

Two directories with the same slug. In Anthropic's Claude for Financial Services repository, the agent itself goes in `plugins/agent-plugins/<slug>/`, which must contain `agents/<slug>.md` and a `skills/` folder. It also needs a matching `managed-agent-cookbooks/<slug>/` directory.

The first directory is the self-contained plugin: the system prompt plus the skills that the agent uses. The second holds the managed-agent wrapper for headless deployment, which consists of `agent.yaml`, depth-1 subagents and steering examples. Both Claude Cowork and the Managed Agent wrapper reference the same agent plugin directory.